Setting up a chatbot on Zoom typically includes enabling the Chatbot feature and using the bot token, because that feature works with bot credentials. This guidance on the Zoom Chatbot API comes from the team-chat skill of the Zoom plugin, a partner-built Claude plugin for planning, building and debugging Zoom integrations. The skill records it in its scopes reference, `skills/team-chat/references/scopes.md`, which sits in the plugin's directory within the anthropics/knowledge-work-plugins repository on GitHub.